The README of anthropics/claude-code-security-review lists two support routes for issues or questions about the Claude Code Security Reviewer, the GitHub Action that uses Claude to analyze code changes for security vulnerabilities. One is to open an issue in that repository. The other is to check the GitHub Actions logs for debugging information.